**Does the mcp-builder example for MCP TypeScript SDK v2 rewrite every fetch failure into a friendly message?**

It does not. Among the errors that `fetch` throws, the example server in Anthropic's mcp-builder skill rewrites only the timeout. It recognizes one by checking that the error is a `DOMException` whose `name` is `"TimeoutError"`. It then throws a readable error, which says that the API did not respond within 30 seconds and suggests trying again or narrowing the query. Any other fetch error is rethrown unchanged.

```typescript
} catch (error) {
  if (error instanceof DOMException && error.name === "TimeoutError") {
    throw new Error("The Example API did not respond within 30 seconds. Try again, or narrow the query.");
  }
  throw error;
}
```